**Explaining a rejection to the end user**

When an organization's AI security server blocks a request through Inference hooks, a Claude Enterprise feature in which Anthropic asks that server for allow or deny verdicts, the server can tell the person why. The explanation has room for 500 characters, and anything past that is cut off. It goes in the verdict's `deny_reason` field, which accepts a string or null. Attaching one to an `allow` verdict has no effect. Delivery is uncertain for verdicts on file frames, the requests that carry a file check, because the message might never reach the user there.

```json
{"action": "deny", "deny_reason": "This request was blocked by your organization's policy."}
```